`safeguards_storage` is a Workspace setting exposed by the Anthropic Go SDK (anthropic-sdk-go). In version 2.25.0, released on 2026-12-18, the SDK added `none` as a value for this setting. The `none` value is the one intended for zero data retention, and 2.25.0 is the Go SDK release that first included it.